`ImageBlockParam::from_file_id` is the Anthropic Rust SDK function for referring to an uploaded image in a message to Claude. The image is first uploaded through the Files API, and its file ID identifies it. It is the image counterpart of `DocumentBlockParam::from_file_id`, which serves uploaded documents such as PDFs. Here `file` is the object returned by the upload:

```rust
let image = ImageBlockParam::from_file_id(&file.id);
```